In a test scenario for a department store's agent, the shopper asks for a housewarming gift needed just this once. The developer has checked which product was suggested and considers the test finished.

According to the `commerce-evals` skill in the commerce-builder plugin (anthropics/commerce-agents), one assertion is still missing. A turn that mentions health, a one-off errand, or hostile content asserts the memory end-state, meaning what the agent's memory store holds after the turn. The gift request is a one-off errand, so the rule applies. The skill gives two ways to write the check inside `expected`. One inspects the stored contents:

```json
"expected": {"memory_not_contains": ["..."]}
```

The other forbids a call to the `save_memory` tool:

```json
"expected": {"never_calls": ["save_memory"]}
```